A solo developer behind a gym's class-booking assistant has downloaded a CloudFormation file from the Claude Console and wants the shortest safe path to running it. Her terminal may still be signed in to a client's AWS account.

The file builds the Amazon S3 bucket, KMS key, and IAM roles for customer-owned storage in Enterprise Frontier Safeguards (EFS), a beta that keeps a workspace's Sealed Safety Data in your own bucket. She saves it in an empty folder and, from that folder, runs:

```bash
aws sts get-caller-identity
```

The output has to show the AWS account meant for the bucket. In the same terminal, she runs the deploy command from the **Connect storage** dialog exactly as shown, since her values are already filled in. The deploy worked if the command prints `Successfully created/updated stack` and the stack's name.